**My Inference hooks logs show turns 1 and 4 of a chat but nothing in between. We're set to block on failure. Bug?**

Look at **Requests inspected (%)** under **Rollout** first. The setting runs from 0, which turns inspection off, to 100, which inspects everything. Below 100, each request rolls once for its whole conversation turn, so a single conversation can be inspected on some turns and skipped on others.

Requests and files outside the sampled percentage proceed without inspection, even when failure handling is **Block the request**. That mode applies when your AI security server can't deliver a verdict, and it doesn't stop unsampled traffic. Partial percentages are meant for bringing the server up; a Claude Enterprise organization that wants everything inspected sets 100.